**Q: I'm a PM, set up as a non-lawyer in the product-legal plugin. My understanding is that the launch review can tell me a launch is blocked without any extra step, but won't clear it until I confirm an attorney has looked. Correct?**

That's right. When the Role under `## Who's using this` in the plugin config is Non-lawyer, the launch-review skill in Anthropic's claude-for-legal repository has Claude ask whether you have reviewed the launch with an attorney. Claude is told not to issue "Clear to ship" or "Ship with conditions" without an explicit yes. The other two calls, "Blocked pending X" and "Needs escalation", don't require this gate, because the skill classes them as review calls, not clearances.